# Older Opus models and the layers of change in Claude Opus 5.6

Much of the work of reaching Claude Opus 5.6 (`claude-opus-5-6`) on the Messages API accumulates with the age of the starting model. Four layers show the pattern.

The outermost layer applies to every starting model. Amazon Bedrock users check their endpoint and regional prefix, and Microsoft Foundry users create a deployment hosted on Anthropic.

The second layer reaches Claude Opus 5, 4.8, 4.7, 4.6, 4.5, and 4.1, along with Claude Sonnet 5. Claude Opus 5.6 does not let a request turn thinking off or force a tool call, so the `disabled` thinking type is removed and forced tool use becomes `auto`. Claude Sonnet 5.5 has its own thinking step, which is to remove the `between_tools` type.

The third layer begins at Claude Opus 4.6 and includes 4.5 and 4.1. Claude Opus 5.6 rejects thinking budgets and sampling parameters, so an effort level replaces the budget and the sampling parameters are deleted. Callers on Claude Models on Google Cloud (Google managed) switch to a global or multi-region endpoint.

The innermost layer concerns the two oldest models. Prefilled assistant turns are removed from Claude Opus 4.5 and 4.1 code, because Claude Opus 5.6 rejects prefill. Claude Opus 4.1 code has two further tasks: it updates the text editor tool if it uses an earlier version, and it handles the `model_context_window_exceeded` stop reason. In the Python SDK, that check reads `stop_reason` on the response:

```python
response = client.messages.create(...)

if response.stop_reason == "model_context_window_exceeded":
    # Handle this stop reason
    pass
```